`claude_in_chrome` local sessions, the Claude in Chrome conversations that run on a user's machine, reach the Compliance API for Claude Enterprise only if they are captured. Capture does not happen while the organization has HIPAA readiness enabled, nor while zero data retention (ZDR) applies to those sessions. After capture, the session persists even if the user deletes the conversation or deletes the scheduled shortcut, a saved prompt run on a schedule, that launched it.